**Federation rule ID and organization ID**

The federation rule ID (`fdrl_...`) and the organization ID (a UUID) are the extra identifiers needed, beyond the tunnel ID and domain, to deploy an MCP tunnel on Claude Platform (research preview) with programmatic access through Workload Identity Federation. The rule is org-level and is not stored on the tunnel, so find its ID on the **Rules** tab of the Claude Console's **Workload identity** page. The organization ID is shown on the **Organization** page at `platform.claude.com/settings/organization`.